# Comparison: A Pitfall to Fix and a Pitfall to Usually Ignore

Among the custom waiting room pitfalls in the Zoom plugin's Video SDK web troubleshooting guide (a partner-built plugin in `anthropics/knowledge-work-plugins`), two call for opposite responses. In these flows a customer is transferred from a waiting session to a main session. One pitfall requires a design change, and the other normally requires nothing.

| | Missed transfer message | Repeated CORS errors |
|---|---|---|
| Where it occurs | The command channel, which carries the transfer message | Requests to `log-external-gateway.zoom.us` |
| What is seen | The customer stays put after Admit | Console spam with CORS 531 errors |
| Effect | The transfer does not happen | Usually telemetry-only; core session and media are not blocked |
| Response | Change how transfer details reach the customer | Treat as noise, with one exception |

**The pitfall that needs engineering work.** For a missed transfer message, the guide recommends holding transfer state on the backend so that the customer can fetch the transfer details after joining. It also suggests considering a single lookup of the transfer when the customer joins the waiting session. That one-time check serves as a race guard, catching a transfer that was issued before the customer was in place to receive it.

**The pitfall that usually needs none.** The CORS (cross-origin resource sharing) errors are loud, but by the guide's account they usually concern only telemetry, and the session and its media keep working. Its recommended action carries a condition: "Treat as noise unless accompanied by actual join or media API failures." A developer who sees the CORS 531 messages alongside a failed join or a failed media call is outside the case in which the guide says to disregard them.